Code that highlights Claude API citations in a PDF should be ready for a page where the quoted passage cannot be located. Rather than assuming success, the Claude Cookbook's Citations notebook (Python SDK, model `claude-sonnet-5-5`) adds highlights only when matches exist and otherwise reports the text as "not found on page", using a page number counted from 1. The branch is `if text_instances:`, applied to the result of PyMuPDF's `page.search_for` on the citation's cleaned quote, held in `text_to_find`.

```python
text_instances = page.search_for(text_to_find.strip())
if text_instances:
    for inst in text_instances:
        highlight = page.add_highlight_annot(inst)
        highlight.update()
else:
    print(f"{text_to_find} not found on page {page_num + 1}")
```